A financial analyst has followed the setup for Anthropic's Skills Cookbook, the `skills/` folder of the anthropics/claude-cookbooks repository. She created a virtual environment called `venv` and installed the requirements into it. When she opens the first notebook, it behaves as though those packages were never installed.

The cookbook's Claude Code guide, `skills/CLAUDE.md`, names this problem directly: the wrong Python interpreter means the wrong dependencies. A notebook runs on whichever kernel is selected, so the guide says to always pick the venv kernel.

In VSCode, she presses Cmd+Shift+P, runs "Python: Select Interpreter" and chooses the venv. In Jupyter, she opens the Kernel menu, picks Change Kernel and selects the venv there. Either route points the notebook at the environment where the dependencies were installed.